**Q: Two headaches with my Zoom Team Chat app: the scopes aren't appearing, and I can't add the app to my account. Where should I look?**

The Zoom plugin's Team Chat setup guide (anthropics/knowledge-work-plugins repository) traces these symptoms to separate causes.

Scopes that don't appear point to the wrong app type. Verify that you created a **General App (OAuth)** and not a Server-to-Server OAuth (S2S) app. The guide warns that Server-to-Server OAuth apps do not support Team Chat or chatbot features, and that only a General App (OAuth) does.

An app that can't be added is missing required configuration. The fix is to complete all the steps on the **Basic Info** and **Features** pages.